**Connected and turned on: user conditions for a listed MCP App**

Connected and turned on are two per-user conditions that Claude applies before listing an MCP App on someone's Artifacts page. Connected means that the user has connected the connector. Turned on means that the user has neither turned the connector off nor set the marked tool to **Blocked**. The marked tool is the one flagged as a global entry point, which lets people open the app without asking Claude. Developers testing their own app are subject to both conditions.